After spotting a bug in an Anthropic sample that builds apps from GitHub issues, an open-source hobbyist drafts a fix and prepares to send it upstream. He should not expect a response. The Long-Horizon Coding Agent Demo, in the repository anthropics/riv2025-long-horizon-coding-agent-demo, was built for the AWS re:Invent 2025 demo and has since been archived. Its README states that the project "is no longer maintained" and that "the code is provided as-is for reference." No further updates, bug fixes or security patches will be made. Issues and pull requests will not be reviewed either, so neither his bug report nor his patch would be looked at. The code remains available to read and learn from, but any fix he needs will have to live in his own adaptation.